**`inferenceCredentialHelperTtlSec` in Claude Desktop on 3P**

`inferenceCredentialHelperTtlSec` sets how many seconds Claude Desktop on 3P caches the output of the credential helper. The credential helper is the executable, named by `inferenceCredentialHelper`, that prints an inference token to stdout. The default cache time is 3600 seconds. This configuration states that default explicitly:

```json
{
  "inferenceCredentialHelper": "/opt/corp/bin/corp-cred-helper",
  "inferenceCredentialHelperTtlSec": 3600
}
```

A value of 120 seconds or less also turns off the expiry check that the app otherwise makes before each turn.